Handling authentication, rate limits and edge cases before they break production, rather than patching them after an incident, was the case Anthropic made in an article dated October 27, 2025. The piece held that traditional integration approaches work but need extensive trial-and-error cycles to find failure modes that could be anticipated upfront. It called for systematic integration planning in place of reactive debugging. Anthropic titled it "How to integrate APIs seamlessly" and listed Claude Code as its product.